**Q: My MCP server has a lot of tool parameters to describe for Claude. Which ones deserve the most care?**

Describe every input, and take particular care with those that have a unit or a format. Claude never sees your tool's code, and the type alone doesn't settle these questions:

- A duration could be in minutes or in hours.
- A price could be in dollars or in cents.
- A country could be a name (Germany) or a code (DE).

If your tool takes a duration of 30, for instance, its description should say whether that means minutes or hours. In the MCP Python SDK, you state this by wrapping the input's type in `Annotated` and adding a Pydantic `Field` with a description, such as `Annotated[int, Field(description="...")]`.